Most of the TypeScript in an event-ticketing company's venue-form filler is plumbing: a loop that passes Claude's actions to a browser, checks on which URLs and files are allowed, and a prompt asking a human before anything is submitted. The SDK can own that plumbing. On October 7, 2026, TypeScript SDK 0.132.0 and Python SDK 1.12.0 added classes, in beta, for the browser use tool and the computer use tool.

The work divides in a fixed way. The developer subclasses one of the classes and writes one method per tool against the company's own browser or desktop automation, which the developer still supplies. The SDK runs the tool loop, the URL and file policies set for the browser, and the developer's approval callback. For the form filler, that means subclassing the browser use class and moving the confirmation step into the approval callback.